The organization's skills and plugins area in Claude.ai is where an owner on a Team or Enterprise plan adds the Clinical Trial Protocol Draft Generation skill. The owner opens it, selects the add button at the top, and uploads the skill zip file, `clinical-trial-protocol-skill`. Before this step, the owner reviews and adjusts the sample skill and confirms that the skills and code execution switches are both on in Organization settings.